**Logging which subagent Claude picked (Claude Agent SDK)**

An application that defines several subagents often needs to record which one Claude chose for a task. The answer travels inside the call that launches the subagent: a `tool_use` block for the Agent tool, which older SDK versions called `"Task"`. Look in that block's `input` for the field `subagent_type`. With `block` as the matched content block, the TypeScript SDK expression is `block.input.subagent_type`, and the Python SDK version looks like this:

```python
if isinstance(block, ToolUseBlock) and block.name in ("Task", "Agent"):
    print(f"Subagent invoked: {block.input.get('subagent_type')}")
```